Sign in with Claude is not limited to plugins. Developers can also add Claude as a sign-in option on the login page of their own app or website. Anthropic described this in its December 16, 2026 announcement of the beta, whose main subject was letting users sign up for or sign in to supported plugins with their Claude account.